# Questions about starting out with Claude Code Projects

Claude Code Projects are in public beta. These answers cover common early questions.

**Who decides what gets worked on in parallel?**
Claude does, acting as Project coordinator in the project conversation, one long-running session. It chooses what becomes a thread (a worker session) and tracks every thread it started. It sees what threads report back rather than every step they take.

**Our Team plan shows a New project button in Cowork. Are Projects on?**
Not necessarily. On the **Projects** page in claude.ai chat or Cowork, that button also creates classic projects, which have no threads. Team and Enterprise organizations must have Projects turned on. Open claude.ai/code/projects/browse in a browser, which works on Enterprise **Standard** and **Chat** seats too, and ask an Owner if **New project** is missing.

**Is a goal required?**
No. In the **New project** dialog, **Name** labels the project in the **Projects** list, and **What do you want to work on?** is an optional line that becomes Claude's goal. You can add one afterward in **Project settings > Memory**. Standing rules go in project instructions, set after creation.

**Why did Claude act before I wrote anything?**
On your first project, it takes its own turn unless you message first, and the turn uses your plan. It may start a thread exploring a readable repository and post **Setup recommendations**. Those repositories and scheduled tasks are on by default; switch off unwanted ones before **Update setup**, or ignore them.

**Can cloud threads use an MCP server?**
They can use your claude.ai connectors that the cloud environment's network access allows. Verify the server shows as connected at claude.ai/customize/connectors.